**Q: Everything on my MacBook is managed with Homebrew. Is there a formula for Anthropic's command-line tool, and what are the alternatives?**

Yes. The tool is called `ant`, and on macOS Homebrew installs it with:

```bash
brew install anthropics/tap/ant
```

Homebrew is one of three install routes. A curl script covers macOS, Linux and Windows Subsystem for Linux (WSL), and `go install` builds the CLI from source, which needs Go 1.26.11 or later. Whichever route you take, you can then run `ant auth login` to sign in, the recommended authentication for local development with Claude Managed Agents (beta) on the Claude API.